`find-discussions`, a command in the partner-built Slack plugin of Anthropic's knowledge-work-plugins repository, gives Claude two instructions about shaping the discussions it finds on a topic. Related discussions are grouped together if they span multiple channels. Claude also highlights three kinds of content wherever they appear in those conversations: conclusions, decisions and unresolved questions.